Andre maintains an editor extension built on the Claude Agent SDK and wants to limit hooks that call out over HTTP during the sessions it starts. Two empty lists in the `managedSettings` option fit:

```json
{
  "allowedHttpHookUrls": [],
  "httpHookAllowedEnvVars": []
}
```

With `allowedHttpHookUrls: []`, no HTTP hook runs, except for URLs that another settings source lists. With `httpHookAllowedEnvVars: []`, HTTP hook headers can include only environment variables that another settings source lists. Both take effect unless the administrator defines `hooks` or enables a plugin. The lists must be empty, because Claude Code ignores either key in `managedSettings` when it has entries.

These keys need Claude Code v2.1.309 or later, or TypeScript Agent SDK v0.3.309 or later. Where an administrator deploys managed settings, Claude Code can also ignore `managedSettings` unless the administrator lets an embedding host add policy.